An IT specialist at a refugee services agency plans to build a new AI tool alone and hand it to caseworkers when it is finished. He suspects they may ignore it.

Kristy Crabtree, Global Lead of Technology for Programs at the International Rescue Committee (IRC), advises getting a cross-functional team together where possible, meaning people from different specialties working on the same project. She gave Anthropic two reasons. Such a team builds something better than one person would have built alone, and people buy into the process because they developed their own judgment as part of it. In the IRC's Burkina Faso pilot with Claude, she said, health professionals working with measurement professionals came up with better ideas for the dashboards, including tracking targets versus actuals and associated grants.